**Q: I administer Claude Code for our engineering team, and we'd prefer not to have background agents available for now. Can I switch the whole thing off, and can I make that stick for everyone?**

Yes to both. Claude Code offers two ways to turn off background agents and agent view entirely. Agent view is the research preview screen, opened with `claude agents`, for dispatching and managing background sessions.

The first way is to set the `disableAgentView` setting to `true`:

```json
{
  "disableAgentView": true
}
```

The second is to set the `CLAUDE_CODE_DISABLE_AGENT_VIEW` environment variable. Either one disables background agents as well as the agent view screen. As an administrator, you can enforce the choice through managed settings.